The tool server behind a ceramics studio's kiln-scheduling agent still advertises the old public login address as the place to get tokens. That address sits behind an IP allowlist which Anthropic's back end can't pass, and the developer has chosen to send that traffic over the private link.

With MCP tunnels on Claude Platform, in research preview, the MCP server has to reference the tunnel hostname as its authorization server. Its `/.well-known/oauth-protected-resource` response should read:

```json
{
  "resource": "https://mcp.<tunnel-domain>",
  "authorization_servers": ["https://auth.<tunnel-domain>"]
}
```

Both values use the tunnel domain: `resource` with the `mcp` hostname, and `authorization_servers` with the `auth` hostname. This change goes with two others, an `auth` route on the tunnel's proxy and split-endpoint discovery metadata on the authorization server. Only the browser-facing `/authorize` endpoint remains on the existing public hostname.